**Q: If we roll out Claude for Outlook and nobody does the admin consent step, what will our users actually run into? I'd like to brief the help desk.**

Without Microsoft Graph admin consent, the tenant-wide grant that lets Claude for Outlook read mail and calendar data, people may see one of three messages on the Claude setup screen:

- "Connect your mailbox"
- "Your admin needs to approve access"
- "Couldn't connect to Microsoft Graph"

Someone who tries again from there may get a window from Microsoft itself that says "Need admin approval".

Tell the help desk that "Couldn't connect to Microsoft Graph" can also come from a sign-in that failed for another reason. A Global Administrator or Cloud Application Administrator can grant the consent.